# How Cowork reports activity through OpenTelemetry

An organization that wants to follow how its members use Cowork can export events through OpenTelemetry, usually shortened to OTel. Cowork sends the events with the OTel logs/events protocol to a collector, the receiving service whose URL the organization supplies. The events give visibility into five areas: user prompts, model responses, API requests, tool usage, and errors.

Monitoring is offered on the Team and Enterprise plans. For sessions that run on a user's computer there is also a version floor, since they need Claude desktop app version 1.1.4173 or later.

The route that an event travels depends on where it originates. By default, Cowork runs the OTel exporter, the component that sends events, on the user's device, and the events leave over that device's own network connection. The collector therefore has to be reachable from users' devices.

Cowork sessions that run in the cloud work differently. Their events come from Anthropic's servers, so a collector receives them only if it can be reached from the public internet. A collector that is visible only inside a company network can serve devices on that network and still receive nothing from cloud sessions.

Public reachability calls for protection. Configure the collector to require authentication, and issue Cowork a credential that can send events and do nothing else. That credential is entered as a header, in a form such as `Authorization=Bearer your-token`, in the **OTLP headers** field in **Organization settings > Data and privacy**.